Developers verifying Access Transparency events on Claude Platform can parse the beta transparency log's checkpoints, tiles, and proofs with tools written for an open standard. Under that standard, a log is published as signed checkpoints that commit to its entries, along with static tiles of hashes and entries that can be cached. A client downloads the hashes and works out any proof on its own. The standard Anthropic's log follows is C2SP tlog-tiles.